**Q: Context editing on the Claude API: how should I tune it so it doesn't wreck my prompt cache?**

Make clears rare and large. Context editing removes old tool uses or thinking to free space in the context window, and every pass rewrites the cached conversation. Two settings keep that under control. Set the trigger high enough that clears happen infrequently, so content goes in a few big batches instead of a little each turn. Then use `clear_at_least`, which sets the minimum amount a clear must remove. With it, a clear is skipped unless it removes enough to be worth the cache write it causes. Even well tuned, treat the feature as a way to gain window space rather than to cut spend.